A platform team at a robotics company keeps a change history of the setups its agents run in. Their sync script reapplies the same settings nightly, and they wonder why those nights leave no entries.

Environment webhooks in Claude Managed Agents (beta) are `environment.created`, `environment.updated`, `environment.archived` and `environment.deleted`. The update event needs at least one changed field, so a no-op update emits nothing. That accounts for the quiet nights.

Two other cases are silent as well. Re-archiving an already-archived environment emits nothing, and an environment's work items emit no webhook events. Deletion does report in both states: `environment.deleted` also fires when an already-archived environment is deleted. The team can subscribe to all four events for its history, and must not count on webhooks to track work items.